Someone who prefers the Claude Code CLI may want the Claude icon in the VS Code editor to launch it rather than the extension's chat panel. Two things make that happen. The standalone Claude Code CLI has to be installed, and one checkbox in VS Code's settings has to be checked. That checkbox is labeled **Use Terminal**, its setting ID is `claudeCode.useTerminal`, and the behavior it enables is called terminal mode.